**A 429, a 5xx, or silence from the token endpoint**

Three outcomes of a refresh call for another attempt in signing in with Claude (currently in beta): a 429 status, any 5xx status, or no reply at all. Reuse the refresh token from the failed attempt, and pause first for at least the time that the server's header specifies, if it sent `retry-after`. The first request may have gone through unnoticed. When it did, the only remedy is a fresh sign-in, and the error that signals this is `invalid_grant`.